Running sessions hear from Claude Tag after a Bundle is attached where they run. A Bundle is a named set of access for Claude in Slack, and Claude Tag tells those sessions that their access changed. This follows both kinds of attach request, the one for a Slack channel and the one for a Slack workspace. The requests are part of the Claude Tag API, which is in beta and available to Claude Enterprise organizations only.